**What does a member see when a file is blocked?**

*I'm new to this and writing help desk notes. When our server rejects someone's upload on claude.ai, what shows up on their screen?*

After your AI security server denies a file check (a beta Inference hooks feature for Claude Enterprise), the member usually sees two pieces of text: the `deny_reason` your server returned, followed by your organization's custom blocked prompt message. That display isn't guaranteed. Some screens and older versions of the apps can show a general error, or no text. The refused file isn't sent, and the member might need to remove it before the message they typed can go out, which is worth including in your notes.